An equity research report built with Anthropic's initiating-coverage skill must include a chart that sets the share-price ranges from each valuation method side by side. Task 4, the chart generation step of this equity-research plugin skill in the anthropics/financial-services repository, marks that chart as mandatory. Its file name is `chart_32_valuation_football_field.png`, and its title reads "Figure 32 - Valuation Football Field".